**`YUVRawDataI420` frames and OpenCV in the Zoom plugin's Windows example**

`YUVRawDataI420` is the Zoom Meeting SDK type that carries a raw screen share frame in YUV420 (I420) format. To convert one with OpenCV, the Zoom plugin's Windows example in anthropics/knowledge-work-plugins allocates a `cv::Mat` of type `CV_8UC1` with `height + height/2` rows and `width` columns. It copies the Y plane (width × height bytes) first, then the U and V planes, each (width/2) × (height/2) bytes.

```cpp
cv::Mat yuvFrame(height + height/2, width, CV_8UC1);

memcpy(yuvFrame.data, data->GetYBuffer(), width * height);
memcpy(yuvFrame.data + width * height, 
       data->GetUBuffer(), (width/2) * (height/2));
memcpy(yuvFrame.data + width * height + (width/2) * (height/2), 
       data->GetVBuffer(), (width/2) * (height/2));
```